**Planning to run agent tools on your own infrastructure through AWS**

Two assumptions need revisiting when Claude Managed Agents tools will run on your own worker and the platform is Claude Platform on AWS. First, do not plan around an environment key for the worker, since IAM is what authenticates it there. Second, do not design the agent around memory stores, as those sessions can't attach them. The setup in question is the `self_hosted` environment, and these are its AWS-specific behaviors.